**Limits on workflow runs and what happens when one is hit**

Several separate limits bear on a dynamic workflow run in Claude Managed Agents (beta), and they are easy to confuse.

The 25-child-thread limit does not apply. A run's threads are ordinary `session_thread` objects, created by the server when the workflow needs them, and they are exempt from that count. A run has its own thread limit, and going over it ends the run with `result.type: "error"` and `result.error.type` `thread_limit_error` on `workflow_run.status_ended`.

Time is a second boundary: once the run's lifetime passes, the error type is `timeout_error`. The server has further limits on a workflow, and exceeding one of them yields `unknown_error`. That value is not specific to limits, because it also covers a run the server couldn't continue and a session that terminated on an unrecoverable error.

A run that ends this way may leave work in flight. Suppose a run thread has made a call that awaits the client's answer when the lifetime expires. The server archives the thread no later than the run's end, and because the thread is waiting, the server stops it first. The outstanding call is then void. The same sequence applies to a thread that is still running, and it applies when the server archives a thread earlier than the run's end, so a client holding a queue of pending calls should discard entries for threads that have been archived.

A client cannot rein in one thread directly as a limit approaches. It may list, read and stream run threads, but it cannot send them input or interrupt one by ID. The available control is to ask the agent to stop the run.